The Rivet module clients named in the rivet-sdk skill of the partner-built Zoom plugin number six entries:

```text
ChatbotClient
TeamChatClient
Meetings*Client
Users*Client
Phone*Client
VideoSdkClient
```

A module client is the Zoom Rivet unit that combines auth and token orchestration, a webhook receiver with event dispatch, and typed REST endpoint wrappers. Three entries carry an asterisk as a wildcard; `MeetingsS2SAuthClient` and `UsersS2SAuthClient` are concrete names that fit the Meetings and Users patterns.